A landscaping company owner has a subcontractor agreement sitting in her e-signature account, waiting for her to sign, and she wants it looked over before she commits. She would rather not download it and paste it somewhere by hand.

Anthropic's Small Business plugin, published in the anthropics/knowledge-work-plugins GitHub repository, covers this with its contract-review skill. That skill includes a reference file, docusign-fetch.md, located at `small-business/skills/contract-review/reference/docusign-fetch.md`. The file instructs Claude to use the DocuSign MCP connector to pull envelopes awaiting signature, so that the contracts in them can be reviewed.

The plugin's README warns that it assists with small business workflows but does not provide financial, tax, legal, or HR advice. She should review the output herself and, where appropriate, have a qualified professional check it before use.